Foundation-tier automated response in Anthropic's Zero Trust for AI agents guide means alerting security teams for investigation, with model-drafted triage context. At this entry tier, anomaly alerts are routed to security operations. Before the human sees an alert, a triage agent produces a structured disposition, which the guide describes as "query, think, report." Organizations at Foundation also establish response procedures for common alert types.